A visiting professor has inherited a civil rights clinic from a colleague on leave. She wants an overview of everything her colleague configured and which parts she can adjust.

Running `/legal-clinic:customize` gives her that overview. The skill belongs to the legal-clinic plugin in Anthropic's anthropics/claude-for-legal repository, and after reading the clinic's config it has Claude list the profile in ten groups:

1. Clinic profile
2. Jurisdiction
3. Supervision style
4. Practice-area templates
5. Semester
6. Output safeguards
7. Seed documents
8. Outputs
9. Workflow
10. Integrations

Each group appears with a one-line summary of its current value, so she can read the present setup at a glance. Claude then asks her to pick a section or describe the change in her own words.